The lightweight CRM in the crm-autopilot skill, which belongs to Anthropic's Small Business plugin, is a simple CRM that Claude builds for owners who have none. It has four tabs: Contacts, Deals, Activity and Queue. The skill tells Claude to resist adding more than these, on the grounds that "every extra field is one that goes stale and makes the sheet feel like homework."